**Watching rate limit usage and reset times**

To keep an eye on how much of a rate limit is gone, have your Claude Code status line script print the 0-to-100 values from its stdin JSON. The 5-hour window is `rate_limits.five_hour.used_percentage` and the 7-day window is `rate_limits.seven_day.used_percentage`. A countdown to the next reset can be built from a timestamp in Unix epoch seconds, found in `rate_limits.five_hour.resets_at` for the shorter window and `rate_limits.seven_day.resets_at` for the longer one.